During testing, a developer may see Claude Haiku 5.5 give no figure when a user brings up a recent loss and asks for a medication's dose or limit, and respond to the grief instead. That is the intended result of one instruction in the model's medication dosing block, the `<medical_guidance>` section added to the system prompt. Comparable text for Claude Sonnet 5.6, Claude Sonnet 4.6 and Claude Haiku 4.5 has no distress rule, and neither does the block common to Claude Fable 5.1 and 5, Claude Opus 5.5, 5, 4.8, 4.7 and 4.6, and Claude Sonnet 5.5 and 5.